**Q: I've been hunting for the toggle that turns off Claude Tag in Slack group DMs while leaving one-to-one DMs on. I assumed there'd be one. Where is it hiding?**

It doesn't exist: no Claude Tag setting covers group DMs alone. Group DMs follow the same two controls as one-to-one DMs, the `Allow direct messages` toggle and the `Who can tag Claude` setting, both on the Claude Tag page. Turning off `Allow direct messages` therefore ends group DMs and one-to-one DMs together, and narrowing `Who can tag Claude` limits who can use either kind. Group DMs also stop wherever Claude Tag is switched off for the workspace.